Text collected from a Claude API stream is not guaranteed to be the full answer. A stream delivers its content incrementally, one `content_block_delta` event per token or chunk, and an interruption can leave the client with only the chunks received up to that moment. A tool that saves a streamed product description to a file, for instance, could end up storing half of it. Handling partial responses is therefore one of the standard practices for streaming code, including code written with the Anthropic TypeScript SDK.